Two checks stand between a workload's identity-provider JWT and access to the Claude API. Anthropic verifies the token against the issuer's public key set (JWKS), and it tests the token against the match conditions of a federation rule, which maps matching JWTs to a service account. The workload then gets back a short-lived `sk-ant-oat01-...` token acting for that target service account. This is the token exchange in Workload Identity Federation, which the Anthropic SDK performs by sending the JWT with the RFC 7523 `jwt-bearer` grant to `POST /v1/oauth/token`.